A regulatory associate was called into a meeting halfway through setup and has come back the next day, unsure whether she must begin again.

The `cold-start-interview` skill in the `regulatory-legal` plugin (anthropics/claude-for-legal) opens with a cold-start check. Claude reads `~/.claude/plugins/config/claude-for-legal/regulatory-legal/CLAUDE.md` and acts on its state:

- If the file does not exist, Claude starts the interview.
- If it contains `<!-- SETUP PAUSED AT: -->`, Claude greets the user and offers to resume from that section.
- If it has `[PLACEHOLDER]` markers but no pause comment, the template was never completed, so Claude offers to start fresh or resume where the placeholders begin.
- If it is populated, with no placeholders and no pause comment, setup is skipped unless `--redo` is given.

Whether her file holds the pause comment or only leftover placeholders, she is offered a way to resume.